**Our security lead says the safest option for Claude Desktop on our cloud provider is to make users approve every single action. Is that right?**

It can work against you. Users who must approve every action may start approving without reading, so decide which actions really need a prompt.

For Claude Desktop on 3P, the deployment that routes inference through a third-party provider such as Amazon Bedrock or Microsoft Foundry, agree on permission modes with your security team before rollout. Three things need a decision: Auto mode, which new Code sessions normally start in unless you turn it off; bypass permissions mode; and the tools that always ask the user first.